A graduate student in urban planning wants several Claude agents to compare zoning proposals quickly. She opens an example notebook expecting a finished research job to adapt, finds none, and also wonders how she would confirm that each agent was told the time.

She is looking at the Claude Cookbook recipe "Multi-agent teams under latency pressure and budgets", which has no task built in. It is Python starter code for a lead agent with parallel helpers and a shared clock, shown to each agent as a line like `[elapsed 252s]`. The developer brings three things: the tools, the prompts and the question. For her, that means zoning lookup tools and her own comparison prompt. A short smoke test at the end of the notebook shows the clock reaching every agent, and she can check from a run's own log that each agent saw it.